The `tools` array of a `pause_turn` continuation must match the one in the original Claude API request. `pause_turn` means the API paused the loop in which it runs server tools, and the pause can land on a `server_tool_use` block whose tool has not executed yet. If the continuation lacks that tool, the API answers with a validation error.